An operations lead at a publishing house suspects that his editors keep asking Claude for the same kinds of help and keep getting stuck at similar points. He wants evidence before deciding what to standardize.

Claude's smart reports, which Anthropic announced in beta for Enterprise plans on September 10, 2026, address this. A report covers four things: the work getting done with Claude, what it costs, where sessions run into friction, and which repeated patterns are worth packaging as shared skills.

The last two items match his question. The friction findings show where sessions go badly, and the pattern findings point to recurring work that could become a shared skill. To get them, he asks an admin to run a report on the editorial team, choosing a time range of up to 28 days and including any questions he wants answered.